**`completed` or `failed` first: no wait tool required**

`status: "completed"` and `status: "failed"` may appear on the first `tool_result` of any tool that the application runs on the Claude Messages API. A call answered this way has ended and doesn't need the wait tool (`wait_20261101`) in `tools`.

```json
{ "type": "tool_result", "tool_use_id": "toolu_01", "status": "completed", "content": "3 files found." }
```

Batch processing is the exception. A `tool_result` block there can't include `status` with any value, `running` included.